**Q: Our hospital runs MEDITECH. Can the Claude for Healthcare plugin pull patient data from it, and is fhir-developer the skill I'd use?**

MEDITECH is supported, but the skill for this is fhir, not fhir-developer. The fhir skill in the Claude for Healthcare plugin connects to a hospital's FHIR R4 server (FHIR is a healthcare data exchange standard), pulls a patient's clinical data and notes, and extracts structured findings. It names Epic, Oracle Health/Cerner, MEDITECH and athenahealth as systems it connects to, along with any SMART-on-FHIR endpoint.

The fhir-developer skill serves a different purpose. It is a FHIR API development guide for building healthcare endpoints, so it fits engineering work rather than retrieving a patient's record.